**Q: We want to run Claude for Legal's scheduled agents behind our own workflow engine. Where in the repo should I look?**

Open `managed-agent-cookbooks/` in Anthropic's anthropics/claude-for-legal repository. It holds the Claude Managed Agent cookbooks, with one directory for each scheduled agent:

```
managed-agent-cookbooks/
  diligence-grid/
  docket-watcher/
  launch-radar/
  reg-monitor/
  renewal-watcher/
```

Those five correspond to the diligence grid, docket watcher, launch radar, regulatory feed monitor and renewal watcher workflows. The directory covers Managed Agent deployment, which means deploying through the Claude Managed Agents API. There you'll find `agent.yaml`, leaf-worker subagents, steering-event examples and per-agent security notes.